`toolRunner` (Java and PHP) and `tool_runner` (Ruby) are the methods that create a tool runner in the Claude API SDKs. A tool runner executes tools when Claude calls them, returns the results to Claude and keeps the conversation state. The feature is in beta, and each method is reached through the client's beta messages namespace. Java chains method calls to get there, PHP follows properties with arrows, and Ruby uses dots and a snake_case name.

```
Java:  client.beta().messages().toolRunner(...)
PHP:   $client->beta->messages->toolRunner(...)
Ruby:  client.beta.messages.tool_runner(...)
```